"If we switch off retention for one studio, who else does it affect?" asks an engineer at a game-localization vendor whose Claude traffic runs on several platforms. The answer changes with the platform, because zero data retention (ZDR) for end customers (the vendor's own customers) has a different scope on each:

| Platform | Scope of ZDR |
| --- | --- |
| Claude Platform | A workspace |
| Claude Platform on AWS | A workspace |
| Claude Models on Google Cloud (Anthropic managed) | A workspace |
| Amazon Bedrock | A whole AWS account |
| Claude Models on Google Cloud (Google managed) | Can cover a whole Google Cloud project |
| Microsoft Foundry | Can cover the whole subscription |

The two AWS rows differ, and so do the two Google Cloud rows. On Claude Platform on AWS the engineer plans around workspaces, while on Amazon Bedrock the unit is the entire AWS account.